**The `betas` parameter for Skills requests**

`betas` is the parameter of `client.beta.messages.create` in the Anthropic Python SDK that takes a list of beta identifiers. The Claude Cookbook notebook "Claude Skills for financial applications" (October 15, 2025) fills it with three values whenever it sends a request that uses Claude's Excel, PowerPoint or PDF skills:

```python
betas=[
    "code-execution-2025-08-25",
    "files-api-2025-04-14",
    "skills-2025-10-02",
]
```

The identifiers name code execution, the Files API and Skills.